The Activity Feed of the Compliance API records changes made to an organization's IP allowlist, which makes those changes auditable. The condition is that the Compliance API has been set up for the organization. The IP allowlist itself is the beta setting in Claude Platform and Claude Enterprise organizations that permits covered requests only from listed IP ranges.